An infrastructure engineer wrote a command filter for Claude Code. When her filter has a bug, commands go through unchecked, and she'd prefer that they stop.

A `.catch` error handler makes a mod's blocking hook fail closed. `on` returns a registration, and `.catch` attaches a handler to that one hook, which answers in its place. Here `guard` is her hook function:

```javascript
on('tool.call', { tool: ['Bash', 'Monitor'] }, guard).catch(async ($, e, next) => {
  if (next.called) return next(e)
  return { deny: 'The command guard failed, so this command was not run: ' + next.error.kind }
})
```

`next.called` tells whether `guard` had already called `next`, passing the call along, when it failed. `next.error.kind` says why the handler was asked, such as `'throw'` or `'timeout'`. If the handler itself throws or times out, Claude Code skips the hook as if it had no handler.